A developer maintaining a newsletter tool is testing each secret found in an agent's sandbox to see who owns it. One token is sent to a URL containing `/v1/claude_code/routines/`, and he is about to fire a trial request with it.

He should stop. A token sent to such a URL is a Claude Code routine token, and a valid request starts a run. When migrating Claude API calls out of `limited` sandboxes in Claude Managed Agents (beta), this kind of token is never tested.

Its owner can be identified without a request. A routine token belongs to the claude.ai organization that owns the routine. He can switch to that organization and read the **Organization ID** under claude.ai > Settings > Account, or ask the routine's owner. He then compares that ID with the Organization ID of the organization that runs the session.